`opensanctions-medicaid` is the source kind that the fraud-detection skill in Anthropic's healthcare repository (anthropics/healthcare) uses to load state Medicaid exclusion lists for detector D3. It iterates over a `states[]` list and unions what it retrieves into one table, `state_medicaid_exclusions`. The data comes from OpenSanctions, which aggregates about 30 state Medicaid sanction and termination lists into a single normalized feed. Each state's file follows this URL pattern, where `<st>` stands for the state:

```
https://data.opensanctions.org/datasets/latest/us_<st>_med_exclusions/targets.simple.csv
```